# Checklist for evaluating embeddings vendors for a Claude-based research tool

A team is building a tool in which Claude answers questions about earnings reports and court opinions. It needs embeddings, which are numerical representations of text, to find relevant passages. Anthropic has no embedding model to offer, so the team must choose an outside vendor. Voyage AI by MongoDB is one candidate with many models, and the team should compare it with several others before committing.

**1. Training data.** Ask how large the model's training dataset is and how relevant it is to the material being embedded. Larger or more domain-specific data generally yields better in-domain embeddings. Voyage AI lists two domain-specific models under its previous generation: `voyage-finance-2` for finance retrieval and retrieval-augmented generation (RAG), and `voyage-law-2` for legal retrieval and RAG. The finance model accepts 32,000 tokens of context and the legal model accepts 16,000. Each outputs 1024 dimensions only.

**2. Inference performance.** Measure embedding lookup speed and end-to-end latency. This matters particularly for large-scale production deployments. Among Voyage AI's latest general-purpose models, `voyage-4-lite` is optimized for latency and cost, `voyage-4` balances quality with efficiency, and `voyage-4-large` delivers the best general-purpose and multilingual retrieval quality. These three share a 32,000-token context length and produce 1024 dimensions by default, with 256, 512, and 2048 also available.

**3. Customization.** Find out whether the vendor allows continued training on private data or specializes models for very specific domains. Such options can improve performance when the text uses a unique vocabulary.